**Users of my agent complain that questions asked mid-task sometimes get no visible answer. We use async tools. Why would replies vanish?**

Timing is a likely cause. With async tools on the Messages API, Anthropic recommends adding text to the answer of a `wait` call that tells Claude to reply to the user. If the user's message arrives while Claude is calling other tools, no wait answer exists to carry that text, and Claude's reply often doesn't reach your application. When the message can wait, keep it until Claude calls only `wait` or ends its turn, then send it.

A related gap affects status displays: text that Claude writes before a `wait` call doesn't always arrive as a `text` block, so your interface shouldn't depend on one being there.